**Model constants or plain strings in the Anthropic Java SDK?**

*I'm new to this library. Typing the model name as a string compiles fine and feels simpler. Is there any reason to bother with the constants?*

There are two reasons: auto-complete and deprecation warnings. A well-typed constant such as `Model.CLAUDE_OPUS_5` gives you both, which is why constants are the preferred choice in the Anthropic Java SDK whenever your version includes the value you need.

The string routes have a narrower purpose. The `of(String)` factory method on enum-like classes such as `Model`, and the `String` overloads on builders that call it, exist primarily for setting a field to an undocumented or not yet supported value. They bridge the wait for an SDK release that includes that value.